**`/mcp` and `/install-github-app` in Claude Code background sessions**

`/mcp` and `/install-github-app` changed for background sessions in Claude Code 2.1.216 (July 20, 2026). When either command ran in a background session that had no client attached, it parked a "needs input" request in the agent view. The change was specific to background sessions and to the case in which no client was attached.